The stakeholder-update skill in Anthropic's product-management plugin sets rules for changing a project's status among Green (On Track), Yellow (At Risk) and Red (Off Track). Move to Yellow at the first sign of risk, without waiting to be sure things are bad. Move to Red after exhausting your own options, when escalation is needed. Return to Green only once the risk is genuinely resolved, not just paused. Each change should be documented, as in "Moved to Yellow because [reason]".